# Worked Example: Capacity Planning for the Claude Agent SDK

A team is self-hosting long-running Claude Agent SDK sessions and expects 40 at once. The host size, overhead, and measurement below are this team's illustrative figures.

**Starting allocation.** A reasonable baseline for a freshly started instance is 1 GiB RAM, 5 GiB disk, and 1 CPU per agent. That describes the start of a session only. Memory climbs with session length and tool activity, so the team plans for real session lengths and concurrency instead of the idle figure.

**Measurement.** They run one representative session to its target length under the expected tool load and record peak RSS (resident set size, the memory the process holds in RAM). It peaks at 2.5 GiB, which becomes the per-session RAM ceiling.

**Agents per host.** Every session is its own subprocess, so RAM bounds concurrency:

```text
agents per host = (host RAM - overhead) / (per-session RAM ceiling)
```

With 32 GiB hosts and 2 GiB of overhead, (32 - 2) / 2.5 = 12 agents per host. Dividing by the 1 GiB baseline would have suggested 30. Forty sessions at 12 per host require four hosts.

**Routing.** The containers form a pool behind a load balancer. Consistent hashing on `sessionId` pins each session to one container, so its requests keep reaching the same running subprocess until the session is evicted or the container restarts.

**Surviving a restart.** Pinning does not protect data. A restart, scale-down, or move to another node loses the default local disk. Because users expect to resume, the team mirrors transcripts to durable storage through a `SessionStore` adapter, starting from the example database adapter. Object store and key-value store examples also exist, along with a conformance suite for custom adapters.